**Following up from a different computer**

You started a Claude Code session on a self-hosted environment (a Team and Enterprise public beta that runs sessions on your own hosts) from one computer and are now sitting at another. There is no need to go back to the first one to send the session a message. Log in to the `claude` CLI on the current machine, then send the follow-up with `--cloud`, subject to that command's account and policy requirements:

```bash
claude auth login
claude -p "your message" --cloud <session-id>
```